Reading verification criteria before writing can reduce them to a checklist measured against intentions instead of against the actual written result. To prevent that, Claude keeps `references/verification.md` closed while it builds and outputs a formative math check, and opens it only after the student file and teacher guide both exist. The file is meant as a gate on the finished artifact. This timing rule governs Step 6, Verify, in k12-check-for-understanding, a skill published in Anthropic's k12-teacher-skills repository.